Claude Managed Agents, Anthropic's beta feature for autonomous agents, supports Fable and Mythos models in matching pairs:

| Fable | Mythos |
| --- | --- |
| `claude-fable-5-2` | `claude-mythos-5-2` |
| `claude-fable-5-1` | `claude-mythos-5-1` |
| `claude-fable-5` | `claude-mythos-5` |

One more Mythos model is supported without a Fable counterpart on the list, namely `claude-mythos-preview`. That brings the count to three Fable models and four Mythos models.